**`/deadlines` and local court rules**

The `/deadlines` skill in the legal-clinic plugin (anthropics/claude-for-legal) states that it does not catch a due date that contradicts local rules. If a clinic student logs such a date, the skill will not detect the conflict. It offers this gap as a reason to calendar any non-routine deadline with a verification marker:

```
[VERIFY: confirm against local rule]
```